**If a second company account is linked to our main one, can it send back thinking blocks that Claude Haiku 5.5 generated under the main account? And what about a contractor's separate, unlinked account?**

The linked account can, and the contractor's can't. A thinking block is a content block of type `thinking` in a response, and one produced by Claude Haiku 5.5 is usable by exactly two kinds of account: the account that produced it, and any account linked to that producing account. Your second company account falls in the second group. The contractor's account is neither the producer nor linked to it, so those blocks don't work there. Keep in mind that adaptive thinking is on by default on Claude Haiku 5.5, so responses can contain these blocks even when the request never mentions thinking.